An integration maintainer at a training provider has three Zoom bugs open: meeting creation stops at the hundredth meeting, a cleanup job fails when removing a user, and a daily cap arrived sooner than planned.

The "Common Gotchas" table in the partner-built Zoom plugin's rate-limiting guide covers all three.

Meeting creation failing at 100 per day is the per-user limit. The fix is to distribute the creates across hosts.

Concurrent DELETE errors occur because Zoom allows only one concurrent DELETE on the same userId. The fix is to serialize DELETE operations on the same user, running them one after another.

An unexpected daily limit arises because Heavy and Resource-Intensive requests, two of Zoom's rate-limit categories, share a quota. On the main REST API the guide gives that combined daily limit as 30,000 for Pro and 60,000 for Business+.